Asking a user for exactly one favorite color out of Red, Green and Blue in an MCP (Model Context Protocol) elicitation needs no per-value display names, because the values already read well. A string schema with the JSON Schema keyword `enum` is enough, here preselecting Green:

```json
{"type": "string", "title": "Color Selection", "description": "Choose your favorite color", "enum": ["Red", "Green", "Blue"], "default": "Green"}
```

Proposal SEP-1330 (created 2025-08-11) calls this a single-select enum without titles and left it unchanged. The proposal does not track protocol changes made after it became Final, which are covered by the current specification.